Marcus pasted several company certificates into one file by hand and pointed Claude Code at it. Now a warning appears and some connections fail.

The file is the one named in `NODE_EXTRA_CA_CERTS`, the variable that makes Claude Code trust a custom Certificate Authority (CA). Either of two warnings means Claude Code couldn't load that file as a whole:

* `Claude Code used only the certificates that it could read in full from the NODE_EXTRA_CA_CERTS file`
* `Claude Code ignored all of the NODE_EXTRA_CA_CERTS file: it holds no certificate that Claude Code can read`

A connection that depends on a skipped certificate can fail. The exception is a skipped certificate that is also in the CA certificate store (by default, the bundled Mozilla set plus the operating system's store), which still works. Marcus should read the complete warning, because its full text explains how to fix the file.